Kenji keeps a database table that links customer projects to an agent's saved notes, and he planned to key each row on the note's location. A colleague points out that notes get reorganized, and a link based on location would break after a move.

In the Claude API on Amazon Bedrock, a memory is a text document at a path inside a memory store, and it also has an ID of the form `mem_...`. That ID stays the same when the path changes. Retrieve, update, and delete operations all take the ID.

Kenji should save the ID in his table. To read a note later, he calls Retrieve a Memory:

```
GET /anthropic/v1/memory_stores/{memory_store_id}/memories/{memory_id}
```

The response includes a `path` field, so he can still display where the note sits. The documented example sends the beta header `anthropic-beta: managed-agents-2026-04-01`.